**Tool use in the Anthropic Python SDK**

Tool use first appeared in the Anthropic Python SDK as a beta in version 0.23.0 on 2024-04-04. Version 0.26.0 (2024-05-16) extended it with the `tool_choice` parameter, image blocks inside `tool_result.content`, and streaming for `tool_use` blocks. Version 0.27.0, released on 2024-05-30, made tool use generally available, including on third-party platforms.